For a proof of concept or a single team, the simplest way to authenticate Claude Desktop on 3P to Microsoft Foundry is the Foundry resource's API key, which needs no per-device preparation. In the in-app configuration window, choose **Static API key** as the credential kind and enter the resource key under **Azure AI Foundry API key**. In managed configuration, this value is the string `inferenceFoundryApiKey`, supported since version 1.2581.0.